**Decision Guide: Capacity, Change, or Documentation in the Operations Plugin**

Six skills come with the Operations plugin for Claude: capacity-plan, change-request, compliance-tracking, process-doc, process-optimization, and risk-assessment. This guide covers the choice among three of them, using the situations that the plugin's marketplace listing gives for each.

**Is the question about people and workload?** Choose capacity-plan, which plans resource capacity by analyzing workload and forecasting utilization. The listing recommends it when heading into quarterly planning, and also when a team feels overallocated and someone needs the numbers.

**Is something about to change, and does the change need sign-off?** The fitting skill is change-request. It creates a change management request containing an impact analysis and a rollback plan. Reach for it when proposing a system or process change that needs approval, or when preparing a change record for review by a CAB (change advisory board).

**Does a process need to be written down?** That is the job of process-doc, which documents a business process with flowcharts, RACI, and SOPs. RACI stands for responsible, accountable, consulted, and informed, and an SOP is a standard operating procedure. Three listed situations call for this skill: formalizing a process that lives in someone's head, building a RACI to clarify who owns what, and writing an SOP for a handoff or audit.

| Situation | Skill | What it covers |
|---|---|---|
| Quarterly planning is approaching | capacity-plan | Workload analysis, utilization forecasting |
| A proposed change needs approval | change-request | Impact analysis, rollback plan |
| Ownership of steps is unclear | process-doc | Flowcharts, RACI, SOPs |